Organization type decides which cost breakdown is available. If yours is a Claude Console organization, you divide cost by workspace using the Usage and Cost Analytics API. If it is a Claude Enterprise organization, that API can divide usage and cost by claude.ai project and by the labels, called project tags, on those projects. The Enterprise-only capability is still in beta, and its beta header is `analytics-usage-cost-2026-08-24`.